**A sectioned, cited .docx from discovery documents**

Findings from a discovery review are easier to use when they arrive as one structured file that points back to the underlying evidence. A .docx legal analysis with distinct sections and source citations is the deliverable a lawyer gets by asking Claude for a memo on the discovery record. Nothing from it should reach a filing until the lawyer has confirmed the document numbers, the dates and the quoted language.